**A 1,000-token passage becomes roughly 1,300 tokens**

Text that counted as 1,000 tokens on Claude Haiku 4.5 comes to around 1,300 on Claude Sonnet 5.6, though the figure shifts with the content. The same increase of about 30 percent holds against Claude Sonnet 4, Claude Sonnet 4.5 and Claude Sonnet 4.6. Anything sized with the old counts, namely spending forecasts and the `max_tokens` setting in Messages API requests, should be revisited during migration. The cause is the different tokenizer, which splits text into tokens.